**Worked example: one batch under the Claude Code Migration Kit's rules**

This hypothetical batch follows the standing rules in the CLAUDE.md of Anthropic's Claude Code Migration Kit, which guides Claude Code through language migrations.

An implementer translating a file meets a construct that neither the rulebook (the translation rules) nor the gap inventory decides. Under the rule "unknown is an answer," it chooses the most conservative representation the target language offers, leaves a greppable TODO marker and moves on. The kit's reasoning is that "a searchable artifact beats a stalled batch."

Two reviewers then examine the file in separate contexts. Both assume the work is wrong and neither edits anything. Suppose they agree on one finding and disagree on another, each citing a rule or a source line as required. A third reviewer rules on the disputed finding, defaulting to not-confirmed. The fixer applies only what was confirmed.

That single fix is acceptable. Later in the batch, however, the same failure appears twice more. The rule "recurring failures move upstream" now applies, and Claude stops repairing individual instances. It writes up which rule produced the failure, queues an amendment to the rulebook, and proposes regenerating the slice of code that rule touched.

Claude does not change the faulty rule itself, even though it has identified the problem. Inside any loop the rulebook is read-only for implementers, reviewers and fixers, who may cite it but never edit it. The amendment waits for the human and is applied between batches, because, in the file's words, "the graded party does not relax its own grader."